# Questions and answers: wait or change something when a Claude Code background session won't start?

Some Claude Code background session failures call for a retry at a better moment, and others need a change first. The background service is the process that hosts these sessions.

**My fork from claude.ai says "This forked session could not be started." Did I lose the original?**
No, the session you forked keeps running. The notice appears in the fork's transcript when you fork a Remote Control session from claude.ai and Claude Code can't finish starting the background session that runs the fork on your machine. Return to the original and fork again once it is idle.

**The service exited and quoted `Error: claude native binary not installed.` Should I wait?**
Yes, if an npm install is running. The install was swapping the Claude Code binary, and the service ran npm's placeholder. Retry when the install ends. If the line persists with no install running, complete the npm install.

**Windows shows `nothing on stderr` with exit code 1 every time. Will retrying help?**
Not by itself. `daemon.lock` names a process that Claude Code can neither signal nor prove is gone, so every new service assumes the lock is held by another and quits. Delete `~/.claude/daemon.lock`, then open the session or dispatch again.

**I accepted the trust dialog in my home directory earlier. Why do I get `The home directory is trusted one session at a time`?**
Workspace trust for the home directory is never saved, so the earlier acceptance doesn't carry over. Run the command from a terminal in your home directory so the dialog can appear, or start from a project directory.